**Capping the number of continuations for a custom Skill**

*Python SDK, custom Agent Skill, long job. How do I keep resuming without risking an endless `while True`?*

Use a bounded `for` loop and leave it as soon as the stop reason is anything other than `pause_turn`, the value the Claude Messages API returns when it pauses a long-running Skill operation. Each pass appends the full response content as an assistant message, then repeats the call with the container ID, the same Skills and the same code execution tool.

```python
client = anthropic.Anthropic()
skills = [{"type": "custom", "skill_id": "skill_01AbCdEfGhIjKlMnOpQrStUv", "version": "latest"}]
tools = [{"type": "code_execution_20250825", "name": "code_execution"}]
messages = [{"role": "user", "content": "Generate and process a large sample dataset"}]
max_retries = 10

response = client.messages.create(
    model="claude-opus-5-6",
    max_tokens=4096,
    container={"skills": skills},
    messages=messages,
    tools=tools,
)

for _ in range(max_retries):
    if response.stop_reason != "pause_turn":
        break
    messages.append({"role": "assistant", "content": response.content})
    response = client.messages.create(
        model="claude-opus-5-6",
        max_tokens=4096,
        container={"id": response.container.id, "skills": skills},
        messages=messages,
        tools=tools,
    )
```

Dropping the `id` would start a new container and lose the turn's earlier files.